**A second approval that gets no follow-up event**

Imagine a client that approves a tool call and then, through a retry, approves the same call again after it has closed. On self-hosted Claude Managed Agents 0.20.0, that second answer might produce no idle event, and the same holds for a repeated denial or result. Code that blocks until the session reports idle could therefore keep waiting. For closed calls, remove the wait on `session.status_idle`.